Writing an onboarding checklist, platform administrator Owen includes a step to install each Claude Code plugin that the team repository switches on. A tester reports that two plugins worked before she reached that step, and Owen suspects a mistake.

Nothing is wrong. By default, a plugin enabled only in a project's `.claude/settings.json` doesn't load at session start until it is installed, but two cases need no install and no command:

* The plugin is in a seed directory.
* The plugin is listed by a relative path in a marketplace, a listing of plugins, that was added from a local path. It loads at session start.

Owen can drop the install step for those plugins. A relative-path plugin in a git marketplace behaves differently: without an install, `/reload-plugins` loads it for the current session only.